**`PreSkillShellCommand` on an older Claude Code version**

A `PreSkillShellCommand` hook runs before the shell commands injected while a skill loads, and it needs Claude Code v2.1.332 or later. If it is added to a settings file before the update, an earlier version such as v2.1.331 opens each interactive terminal session with a warning dialog: `Unknown hook event "PreSkillShellCommand" was ignored`. Those earlier versions run injected commands without calling the hook.